**Off for the whole company, or off for a few machines**

Noah looks after shared training-room computers at a company on the Claude Enterprise plan. He is asked to switch off Claude Code Remote Control and cloud sessions on those computers only, and he is searching for two settings to add to their policy file.

Only one such key exists. Remote Control can be disabled per device with the `disableRemoteControl` setting, which suits the training room. Cloud sessions have no per-device managed settings key, so Noah can't switch them off that way.

The organization-wide switch sits elsewhere. On Team and Enterprise plans, an Owner enables or disables both Remote Control and cloud sessions for the whole organization in Claude Code admin settings at https://claude.ai/admin-settings/claude-code. For cloud sessions, Noah would need to take the request to an Owner, knowing that the change applies organization-wide.